**Q: Someone on my team mentioned writing the first few characters of the model's reply yourself. What is that called, and what is it for?**

The technique is called prefilling. Anthropic's November 10, 2025 article "Best practices for prompt engineering for 2026" described it as starting the AI's response for it in order to guide format, tone or structure, and listed it among the advanced techniques. The article recommended prefilling in four cases: when you need JSON, XML or another structured format, when you want to skip conversational preambles and get straight to content, when you need to maintain a specific voice or character, and when you want to control how the response begins. It called the technique particularly powerful for enforcing output formats or skipping preambles.